The `supervisor-review-queue` skill in Anthropic's legal-clinic plugin gives a supervising professor three actions on queued student work. Approve sets the item's status to approved, notifies the student and logs the action. Edit-then-approve lets the professor edit inline; the edited text becomes the approved version, and the original stays in the log so the student can see the diff, which the skill calls a teaching moment. Return sends the item back with a note, after which the student revises and resubmits.